Inviting a visitor through the Zoom Rooms API is done with `POST /visitor/invitation` (`createInvitation`), and a location's visitors are listed with `GET /visitor/invitation` (`invitationList`). Once an invitation exists, `/visitor/invitation/{invitationId}` addresses it: GET returns its details (`getInvitation`), PATCH changes it (`updateInvitation`) and DELETE removes it (`deleteInvitation`). All five calls belong to the Visitor Management tag, as recorded in `rooms.md` in the partner-built Zoom plugin of anthropics/knowledge-work-plugins.